Local session endpoints are a part of Anthropic's Compliance API on which an organization can build retention and review of Claude sessions. According to the Claude changelog, the endpoints are generally available for Claude for Microsoft 365 sessions in Excel, PowerPoint, Word, and Outlook. Retention and review for those four applications can therefore be built alongside the same work for Cowork and Claude Code sessions.